**Skipping the download step for dealership photos**

A used-car portal receives feeds containing links to vehicle photos. Felipe's script downloads each one and base64-encodes it, just so Claude Sonnet 5.6 can draft an advert.

The Messages API can take the link itself: in the `image` content block, use the `url` source type in place of `base64`. Amazon Bedrock and Claude Models on Google Cloud (Google managed) are exceptions, since they accept base64 sources only.

Felipe should also know that an organization admin can disable this route. The switch is **Allow images and PDFs by URL**, found on the **Capabilities** page of the Claude Console. It starts out on, and changing it can need up to an hour to take effect. The setting exists only on the Claude API, Claude Platform on AWS, and Claude Models on Google Cloud (Anthropic managed).